**We call Claude through Microsoft Foundry. Someone said I need an Anthropic organization for user profiles. Does that mean switching our model calls to its credentials?**

You do need the organization, but your model calls stay as they are. On Microsoft Foundry, Amazon Bedrock, and Claude Models on Google Cloud (Google managed), user profiles (the records used to attribute requests to end customers) are created in an Anthropic organization on a different platform, usually the Claude API.

That leaves you with two sets of credentials doing separate jobs. The Anthropic organization's credentials serve only to manage user profiles. Requests to Claude continue to authenticate with your cloud platform's credentials, which in your case are the Microsoft Foundry ones.